**Q: My HTTP server speaks MCP 2026-07-28 and listens for `notifications/cancelled`, but nothing arrives when I cancel a tool call in the MCP Inspector. Is the Inspector broken?**

No, you are waiting for the older signal. On a modern connection (the 2026-07-28 revision) over Streamable HTTP, the Inspector cancels a running tool call by closing the SSE response stream that belongs to that request. The closed stream is the cancellation signal in this revision, and it takes the place of `notifications/cancelled`.

The notification still appears in two cases: on legacy connections, which predate 2026-07-28, and over the stdio transport. To confirm which era you negotiated, check the badge on the **Protocol** tab's Messages header or look in **Connection Info**.